Approach A (Structure-Based Coordinates) in the pdf skill's FORMS.md, from the anthropics/skills repository, computes where text goes on a non-fillable PDF form using label positions extracted into `form_structure.json`. For a text field, the entry box starts a small gap of 5 after the label's right edge and shares the label's top. It extends right to the next label or the row boundary, and down to the row boundary line below or to the label's bottom plus the row height.

```
entry x0 = label x1 + 5
entry x1 = next label's x0, or row boundary
entry top = same as label top
entry bottom = row boundary line below, or label bottom + row_height
```